**The install scope check in commercial-legal setup**

The install scope check is a step in the cold-start-interview skill of the commercial-legal plugin, from Anthropic's claude-for-legal repository. Before the orientation, if Claude notices the working directory is inside a project rather than the user's home directory, it is to warn once that the plugin may be project-scoped and able to read only files in that directory. Reading from Downloads, Documents or Dropbox calls for a user-scoped install, described in QUICKSTART.md. The user then confirms whether to continue or pause to reinstall. In the home directory the check is skipped silently.